**Q: I've always treated 401 and 403 from Zoom as basically the same thing and just fetched a fresh token for both. Is that the right approach?**

No. The Zoom plugin's common-errors reference, part of Anthropic's `knowledge-work-plugins` repository, treats them as separate problems in the Zoom REST API. `401 Unauthorized` means authentication failed: the token is invalid or expired, or the `Authorization` header is missing. Its solution is to refresh the access token and check the token format. `403 Forbidden` means permission was denied: scopes are missing, the user lacks permission, or shared access has not been granted. For that status the reference says to add the required scopes and check the user's role, so refreshing is the listed remedy for the 401 case rather than the 403 case.